Late in an on-call shift, Ruslan is logged in over SSH to a remote machine that has no browser. A Model Context Protocol (MCP) server there is misbehaving, and he wants to explore it interactively instead of composing one-off commands.

The MCP Inspector's TUI client covers this case. It is an interactive terminal UI for when a browser isn't available or wanted, and the `--tui` flag selects it:

```bash
npx @modelcontextprotocol/inspector --tui node path/to/server/index.js
```

The TUI shares its core with the Inspector's Web and CLI clients, so the connection behaves as it would in either of them. One warning applies to Ruslan's setup. In SSH and headless sessions with no OS keychain, the Inspector saves secrets such as OAuth tokens and stdio `env:` values to `~/.mcp-inspector/secrets.json`, unencrypted unless he supplies a key.